**Fallback entries: how the refusal fallback middleware builds a retry**

An entry in the fallback list of the Claude SDKs' beta refusal fallback middleware is a set of changes to your original request. Each retry begins from that original and applies exactly one entry, so entries never accumulate. A field with a value replaces the request's value, a `null` field is removed, and an omitted field keeps the request's value. `output_config` follows the same three rules for each subfield.

```json
{"model": "claude-opus-5", "speed": null}
```

This entry replaces `model`, removes `speed`, and leaves the rest alone.